**Matcher field types in Claude Code mods**

A matcher field, part of the filter object passed as the second argument to `on` in a Claude Code mod, takes one of three forms: a value, an array of allowed values, or a regular expression. Each JavaScript line registers the function `hook` with one form:

```javascript
on('tool.call', { tool: 'Bash' }, hook)
on('tool.call', { tool: ['Edit', 'Write'] }, hook)
on('tool.call', { tool: /^mcp__github__/ }, hook)
```

The first matches Bash calls only, and the second matches Edit and Write calls. The third matches any tool whose name starts with `mcp__github__`, which covers every tool of one MCP server. A Read call matches none of them.